The Binder Gauntlet guide, from Anthropic's `anthropics/life-sciences` repository, expects the controls, meaning known binders and non-binders of the target, to go through the identical screen first, before the miniprotein designs. Their numbers then appear beside the design panel's numbers in the validation dossier. The guide warns that when the screen cannot separate the target's known partner from a shuffled sequence, the panel's own numbers tell you little.